A Primary Owner on a Claude Team or Enterprise plan may click an exported artifact link and find that it won't open because the artifact is private to someone else, whether that person is a current user or a former one. This is expected behavior. The organization data export names private artifacts in its list, but its links do not carry permission to view them.